**Q: I'm in charge of picking AI tools for our department. Is "Claude Team" a separate app, and can anyone in the world sign up?**

Claude Team is a subscription tier. Specifically, the Team plan is a paid plan for the Claude chat experience, designed for teams that want to use Claude together. It is not free, and it is not offered everywhere: the Team plan is currently available only in certain supported locations. Before planning a rollout, check that your location is one of the supported ones. If it is, the plan gives your department a larger per-session usage allowance than the Pro plan, plus centralized admin tools and billing management.